**Q: I feed my agent's answer into other Python code, and parsing free-form text is painful. Can the Claude Agent SDK give me JSON in a shape I define?**

Yes. The feature is called structured outputs, and version 0.1.7 of the Python Claude Agent SDK added support for it. With structured outputs, an agent can return validated JSON that matches a schema you supply, so your downstream code works with a shape you defined instead of parsing prose.

Make sure the installed SDK is 0.1.7 or later. The setup guide for the feature was published at https://docs.claude.com/en/docs/agent-sdk/structured-outputs.